**Worked example: troubleshooting an nCino configuration with Claude and the nCino MCP**

This walkthrough imagines an nCino administrator who is tracking down a configuration problem. The administrator uses the nCino MCP, a connector from the Claude marketplace that ties Claude to an nCino environment and replaces clicking through the console with conversation. Each step uses a capability that the connector's listing describes.

1. **Find the available sandboxes.** The administrator opens by asking Claude which sandbox orgs they can access.
2. **Look for a known cause.** Next comes a request to search nCino help documentation and known issues for the symptom.
3. **Check the release.** The administrator asks Claude to review the contents of a release and its package dependencies.
4. **Inspect the configuration.** Claude can look at items such as Apex classes, flows, FlexiPages, validation rules, feature flags and system properties, so the administrator asks it to inspect the validation rules and feature flags that seem relevant.
5. **Try a change.** Suspecting a feature flag, the administrator asks Claude to change it. The nCino MCP can change feature flags or system properties, but only in a registered sandbox org, because configuration changes are limited to those orgs. The tool that runs such a change is annotated as destructive, which lets the AI client require approval before the change goes ahead.

Steps 1 to 4 ask about, search, review or inspect information. Step 5 is the only one that alters configuration, and it is the one that the registered-sandbox limit governs.